**A backup that stops before the last project**

A biotech startup's script backs up claude.ai projects and quits when a page comes back with fewer items than it asked for. The developer notices that some projects never reach the backup.

A short page isn't the end. In the Compliance API for Claude Enterprise organizations, a page of the project list or project attachment list can hold fewer entries than `limit`, or none, even when `has_more` is `true`. The script should continue until `has_more` is `false`.

Both lists paginate with an opaque `next_page` token instead of the `first_id`/`last_id` cursors that chats and the Activity Feed use. The token goes back as the `page` query parameter. Here `$NEXT_PAGE` holds the previous response's `next_page`:

```bash
curl --fail-with-body -sS -G \
  "https://api.anthropic.com/v1/compliance/apps/projects/claude_proj_01KGp4eZNug9ri4kE35RSppq/attachments" \
  --data-urlencode "page=$NEXT_PAGE" \
  -H "x-api-key: $ANTHROPIC_COMPLIANCE_ACCESS_KEY" \
  -H "anthropic-version: 2026-10-21"
```

The key is a Compliance Access Key with the `read:compliance_user_data` scope.